**`MultiModalLLMCompletionProgram` in LlamaIndex (Python)**

`MultiModalLLMCompletionProgram` is the LlamaIndex class that the Claude Cookbook multi-modal notebook, published March 8, 2024, uses to extract structured output from an image. It joins four ingredients into one program: a Pydantic output class that defines the fields of the answer, the image documents to read, a prompt template with the instructions, and an `AnthropicMultiModal` LLM, which is LlamaIndex's multi-modal wrapper for Anthropic models.

```python
from llama_index.core.program import MultiModalLLMCompletionProgram
from llama_index.multi_modal_llms.anthropic import AnthropicMultiModal

llm_program = MultiModalLLMCompletionProgram.from_defaults(
    output_cls=TickerList,                    # Pydantic output class
    image_documents=image_documents,          # loaded images
    prompt_template_str=prompt_template_str,  # prompt text
    multi_modal_llm=AnthropicMultiModal(max_tokens=300),
    verbose=True,
)
```